Dmitri, an operations lead at a logistics firm, did receive his Claude Console login email, yet neither the link nor the verification code gets him in. He is about to start trying one fix after another. A better order exists. He should first take note of the error message on his screen. Next, he should visit the Claude status page, which shows whether there are any known service disruptions or maintenance activities. If the status page reports an ongoing system-wide incident, it's best for Dmitri to wait until service is restored before he attempts any further troubleshooting of his Claude Console login.